Marcus looks after software for a chain of veterinary practices. He packaged a scheduling-help plugin as an archive and listed it in the company's catalog file. The catalog loads, but receptionists can't see the new plugin anywhere.

The catalog is a plugin marketplace for Claude Desktop on 3P, defined in `marketplace.json`. When a marketplace loads yet one plugin is absent from the **Plugins** page, `main.log` can reveal the cause. Marcus opens it on an affected machine and finds this text:

```
archive has no sha256
```

The message tells him that the plugin's archive is listed without its digest. The remedy in Claude Desktop on 3P is to add the archive's digest to `marketplace.json`. Marcus calculates the digest of the archive he published and records it in that file.